Each time Anthropic checks a customer-managed encryption key (CMEK) on Claude Platform or Claude Enterprise, four expected access-denied errors land in AWS CloudTrail, and an engineer may want them out of view. Excluding them means requiring three values on the same event: the account `915198916910`, the key's ARN in the form `arn:aws:kms:<REGION>:<AWS_ACCOUNT_ID>:key/<KEY_ID>`, and the string `Y21lay12YWxpZGF0aW9u`, which any caller can set and which therefore can't be used alone. In that order, the fields are `userIdentity.accountId`, `resources.ARN`, and `requestParameters.encryptionContext.associatedData`.